A cloud administrator named Tomás has created an IAM role in AWS for an agent that prepares nightly reports. He now needs the agent's Terraform configuration to name that role as the identity for its runs.

The Anthropic Terraform provider handles this in the `anthropic_beta_agent` resource, which defines a Claude Managed Agents agent. Its `execution_identity` attribute sets the execution principal for the agent's runs, and the nested `aws_role` block has one optional attribute, `role_arn`. That string holds the IAM role's ARN and can be at most 2048 characters long. With the sample ARN from the provider's documentation, the setting looks like this:

```terraform
execution_identity = {
  aws_role = {
    role_arn = "arn:aws:iam::123456789012:role/my-agent-runner"
  }
}
```

Tomás replaces the sample value with the ARN of his own role.